A conversation history for the Claude API is a list of messages that the app itself maintains, one list per conversation. The Claude API doesn't remember earlier messages, so this list is what lets Claude follow a chat. The app saves every message in the list, sends Claude the whole list each time a new message arrives, and leaves the entries already in the list unchanged. A clothing shop's returns assistant would keep one such list for its chat with a customer named Leo.